When several Claude Code conversations are going at once, you can let Claude in one of them check on, message, or archive the others. Work that involves applications on your screen can be handled by letting Claude open those apps and take control of the screen, and services like Linear, Slack, and GitHub can be hooked up as external tools. All of these are capabilities of a session in the Claude Desktop Code tab.